**Q: How do I clear "Claude Tag is unavailable because Routines aren't enabled" in Slack?**

An admin opens **Organization settings > Capabilities** (`claude.ai/admin-settings/capabilities#claude-code-routines`) and looks at the **Scheduled tasks** switch, which is the setting that the message calls Routines. If the switch is off, turn it on. Then mention Claude in Slack again; a normal reply means the setting took effect. Three cases call for your account team instead: the switch is already on, the switch can't be changed, or turning it on doesn't clear the reply. A restriction on the organization that blocks Claude Tag produces the same message, so the switch isn't always the cause.